**Our old setup guide says to pick the closest Google Cloud region for Claude. I want to try Claude Opus 5.5. Does that advice still hold?**

It doesn't hold for Claude Opus 5.5. On Claude Models on Google Cloud (Google managed), regional endpoints, where you name one region such as `"europe-west1"`, serve only Claude Sonnet 4.6 and earlier models. Anything newer must be called through the global endpoint (`"global"`) or a multi-region endpoint (`"us"` or `"eu"`).

With the Anthropic Python SDK, a call on the global endpoint looks like this:

```python
from anthropic import AnthropicVertex

client = AnthropicVertex(project_id="MY_PROJECT_ID", region="global")

message = client.messages.create(
    model="claude-opus-5-5",
    max_tokens=1024,
    messages=[{"role": "user", "content": "Hey Claude!"}],
)
```

On Claude 4.5 and later models, multi-region endpoints cost 10 percent more than global endpoints.